A product engineer named Hana has to check whether a new design matches the project specification and the company's strategic plan. The files sit in several team sites and her own cloud folders, and she is tired of downloading each one and attaching it to a chat.

The Microsoft 365 connector for Claude, which Anthropic announced on October 16, 2025, removes that step. Through the connector, Claude can search and analyze documents across Microsoft SharePoint and OneDrive sites and libraries. Anthropic describes the range of documents as running from project specifications to strategic plans. Hana does not have to upload files to Claude manually, because Claude searches them through the connection. Once her administrator has enabled the connector and she has authenticated with her account, she can ask Claude to find and analyze the specification and the plan.